Newly hired as an IT manager, Tomás hears colleagues mention a system that knows which laptops, user accounts and cloud servers the company has and how they connect. While browsing the Claude marketplace he finds an entry for it and wants to know what kind of product it is.

According to its Claude marketplace listing, JupiterOne is an agentic risk management platform. It maps four kinds of things: cloud resources, identities, devices and vulnerabilities. It also maps the relationships between them, and it places all of this in a queryable graph, meaning a connected structure that can be searched with queries.

That graph is what the JupiterOne connector for Claude works with. Through the connector, Tomás can address the graph in natural language, for example to run queries against the asset inventory or to explore its entity types.